**Q: How does @Claude end up with access to GitHub repos? We have a couple of profiles on the same channel, each listing different repositories, and I can't tell what it can reach.**

Add the grants together. An @Claude identity profile, a named and reusable bundle of policy, can grant the session read access, and optionally write access, to specific GitHub repositories. The effective set of repository permissions is the union across every profile that applies to the session.

If one profile grants access to a first repository and another grants access to a second, a session that both profiles apply to can reach both. The `config-guide` skill of the `claude-tag-troubleshoot` plugin covers how this interacts with an agent scope's default source repos in `github-and-instructions.md`.